**Sparing simple tasks a needless advisor call**

In workloads with both easy and hard tasks, reminding every executor model to use Claude Platform's advisor tool (beta) can send trivial tasks to the higher-intelligence advisor model for no reason, since the reminder drives calls up. One fix is to send it only when a complexity signal your application already calculates marks the task as complex. Another is to delay it until just before the third assistant turn, by which time two-turn tasks are done. In Anthropic's example nudge loop, that means changing `NUDGE_TURN` from 2 to 3.